Who the message is for, how urgent it is, and whether it travels by email, support ticket, chat or another channel (which determines formality) all shape a customer reply. So do the situation type (question, issue, escalation, announcement, negotiation, bad news, good news or follow-up), the relationship stage (new, established or frustrated/escalated) and the stakeholder level (end user, manager, executive, technical or business). Working out these six items from the user's input is step one, "Understand the Context", of the /draft-response skill in Anthropic's customer-support plugin.